**How can I confirm my capture folder is valid without touching the Claude API?**

Use the dry-run flag of `drop_block_probe.py`, the script that replays saved requests to test preserved thinking (the check that binds each `thinking` block to its conversation on models such as Claude Fable 5.2):

```text
python3 shared/preserved-thinking-migration/drop_block_probe.py captures/ --dry-run
```

That validates the capture, prints the plan and sends nothing. Sending is opt-in: the probe makes requests only when you pass `--yes`, and a bare invocation prints the plan and stops. While reading the dry-run output, check how many thinking blocks the captures hold, because conversations that never replay one produce a perfect score that proves nothing.